Exterior paint needs the right temperature, so a painting contractor's scheduling app in Python lets claude-opus-5-6 request the weather. The weather function always needs a place, accepts only two spellings for the unit, and should get no extra fields.

Strict tool use on the Claude API enforces such rules when they are written into the schema. The quick-start `get_weather` tool, defined with `"strict": True`, has an `input_schema` of this shape (descriptions left out):

```python
"input_schema": {
    "type": "object",
    "properties": {
        "location": {"type": "string"},
        "unit": {"type": "string", "enum": ["celsius", "fahrenheit"]},
    },
    "required": ["location"],
    "additionalProperties": False,
}
```

The input is an object. Only `location` appears in `required`, which leaves `unit` optional. The `enum` limits `unit` to `celsius` or `fahrenheit`, and `"additionalProperties": False` shuts out unlisted keys. Inputs follow these rules when the stop reason is `tool_use`.